**My SQL lookup on email is already case-insensitive. Can I link a Sign in with Claude user to whatever row comes back?**

No. In Sign in with Claude (beta), the email lookup happens in the account-linking step, when the ID token's `sub` claim, the user's stable identifier for your app, isn't on any account yet. Query by the token's `email` claim, ignoring case, but treat the rows as candidates. A database can match addresses that aren't actually the same, and linking on such a match could put your user inside someone else's account.

Compare every returned address with the claim in your application code before using the account. The `email` claim requires the `email` scope.